**`tool_use_id` (Claude API tool result block)**

`tool_use_id` is the property of a tool result block that ties the result to the request it answers. A tool result block is what the developer sends to Claude after running a tool, and its `tool_use_id` must match the ID of the original tool use block, the block in which Claude asked for the call. In Python the value can be copied from the response:

```python
"tool_use_id": response.content[1].id
```

In this example the tool use block is at `response.content[1]`.